**Claude for Government, Bedrock GovCloud and Vertex Assured Workloads**

Claude for Government, Amazon Bedrock in AWS GovCloud, and Google Cloud Vertex AI with Assured Workloads are the options Anthropic gives to customers who require FedRAMP compliance. FedRAMP is a certification that applies to cloud services. Claude for Government is Anthropic's FedRAMP High offering, while the other two provide Claude models through FedRAMP-authorized cloud service providers (CSPs). Anthropic says such customers must use one of these routes.